The offline stand-in model in the support-desk example of anthropics/single-agent-loop-kit is a set of keyword rules written for the Tamberwick Home app as it ships. It has no way to choose a tool or a route that a later change adds. Once the app has been changed, an offline run therefore shows only that the old paths still work. For a new path, the example's runbook names unit tests with a scripted model as the way to exercise it before paying for a live run.